**My understanding is that Anthropic pitched file creation as Claude taking over the whole project, strategy included. Is that how they framed it?**

No, Anthropic described a division of labor. Its September 9, 2025 file creation announcement said that giving Claude a private computer environment, where it can write code and run programs, transforms Claude from an advisor into an active collaborator. In that framing the user brings the context and strategy, while Claude handles the technical implementation behind the scenes. Anthropic said this shows where it is headed: making sophisticated multi-step work accessible through conversation.